`claude self-hosted-agent-proxy doctor` runs inside the proxy's container when Claude Code's self-hosted Agent Proxy is deployed in Kubernetes. Its output includes an update-host line. That line fails when the pod can't reach `downloads.claude.ai`, and such a failure is expected.